**Remembering the last review without building a store**

When a scheduled review agent should pick up where its previous run stopped, it needs the earlier findings and the files it looked at. The Claude Cookbook scheduled repository reviewer gets both without any storage layer of its own: the prior pass is carried forward whole, and the new run does not begin empty. Some jobs suit a fresh start instead, so this is a choice to make per job. The mechanism is the Claude Agent SDK's resumed session, which Python code requests like this:

```python
ClaudeAgentOptions(resume=...)
```